Two questions sort out which Claude product an account holds: who sends the bill, and where is it managed? Billing by Anthropic, with management in the Claude Console and at claude.ai, means a direct Anthropic account. Charges listed as AWS service usage, with settings in the Amazon Bedrock console, point to Claude in Amazon Bedrock. An AWS Marketplace purchase can be either of two things. A chat plan run from claude.ai is Claude Enterprise, and an API platform run from the Claude Console and the AWS Console is Claude Platform on AWS.